`enforcement_actions` and `enforcement_status` describe enforcement on a Claude API user profile at two levels of detail. The first lists open actions, each with a `type` (`restriction` or `ban`), `id`, `reason`, `opened_at`, and `expires_at` or `null`. The second summarizes them: `banned` while a ban is open, `restricted` while any other action is open, `unrestricted` when none is. Treat any other value as `restricted`. Requests with `user-profiles-2026-09-04` or an earlier user profiles beta in `anthropic-beta` omit both fields.